A medical director will be signing off on recommendations drafted by software, and she wants to know how it gets from a provider's paperwork to a suggested outcome.

The Intake & Assessment subskill, the first stage of the Prior Authorization Review Skill in the anthropics/healthcare repository, lays out the steps. It collects the prior authorization request details: member, service, provider and clinical documents. It extracts structured clinical data from the documentation and maps that clinical evidence to the coverage policy's criteria. It then performs a medical necessity assessment and generates a recommendation of APPROVE, DENY or PEND, where a pend leads to a request for documentation.

The skill's README adds two conditions. In default mode the AI recommends APPROVE or PEND only and never DENY, with decision logic configurable in `rubric.md`. Every recommendation also requires review and confirmation by appropriate professionals before it becomes final.